**Making the sample push a real branch**

To ship an actual branch to staging with the Python client from the Claude Managed Agents (beta) async tools tutorial, real deployment logic and failure handling both have to come from you. The sample sends an error result when the deploy raises an exception, but other failures still need code, for example a session event stream that stops early. The real logic goes in place of the function called on this line, which only pauses for 2 seconds and reports fixed text:

```python
text, is_error = run_deploy(tool_input), False  # Your own code
```

That placeholder function is `run_deploy`.